**Why a synced plugin won't turn off in Claude Code**

An organization can require a synced plugin, and a plugin with that status can't be disabled in Claude Code. If a synced plugin refuses to switch off, check the wording of the message for the organization requirement. In this case Claude Code identifies the plugin as `<name>@synced` and prints `Plugin "<name>@synced" is required by your organization and can't be disabled here`.